**The "How do you want to sign in?" dialog box**

"How do you want to sign in?" is the dialog box that Claude shows first when a person adds an MCP connector offering sign-in with Claude (beta), provided the person's plan and app support the option. It presents two choices. **Continue with Claude** lets the person sign up or sign back in with their Claude account. **Use a different login** opens the developer's usual login page, for another email, Google, or a work sign-in.